Removing mistakes from a Tella video, making auto cuts, and handling layouts, titles, callouts, transitions and camera moves are all tasks covered by skills in one Claude marketplace plugin. The same set of skills extends to planning videos, to Shorts, and to launch and changelog videos. According to its marketplace listing, the plugin that adds these skills to Claude is Tella.